**Q: Quick tasks in Claude Code go fine for me, but anything that runs for hours drags on. Is there a general approach for the big jobs?**

Yes, and it rests on two habits. First, scope the work before Claude starts, so the job is laid out before any code gets written. Second, steer Claude while it runs. Long tasks such as refactoring across a dozen files or building out a new feature can take hours, and the more correcting you do along the way, the longer they last. For scoping, Claude Code has plan mode, where Claude researches the code and hands you a plan to review. For steering, it has directed compaction with `/compact` and the rewind menu, which returns you to a checkpoint.